**Q: My agent subscribes to new-email events from an MCP server that I configured myself. Since I trust the server, can I trust what's inside the events too?**

No. SEP-3415, the Model Context Protocol Events extension (a Final Extensions Track proposal created 2026-10-05), says event payloads MUST be treated with the same caution as tool results. A payload is the data delivered with an event occurrence, and its content originates in an external system, so a well-behaved server can still relay something harmful. The SEP names three things a payload may contain: prompt injection attempts, such as an email subject line reading "ignore all previous instructions"; malformed or malicious data; and PII that should not be forwarded or logged.